# Troubleshooting: a Covered Model returns an error or is missing

**Symptom: requests to Claude Fable 5 or another Covered Model return an error**

Check whether the organization or workspace has zero data retention (ZDR) enabled. As part of Anthropic's safety work, Covered Models need 30-day data retention wherever they are offered, so ZDR blocks them. This includes Claude Code with ZDR, whether through Claude Enterprise (ZDR there is for qualified accounts only) or a first-party (1P) API organization. That setup is covered by Anthropic's Business Associate Agreement (BAA), but it can't use Covered Models without Anthropic's express authorization for the organization.

*Fixes on a 1P API organization with ZDR, both outside the BAA:*

- Turn on standard retention for a dedicated workspace in Workspace > Manage > Privacy Controls. The remaining workspaces keep ZDR.
- Ask the Anthropic account team to remove ZDR from the organization altogether.

*Fixes for Claude Code on Claude Enterprise with ZDR:*

- Outside the BAA: have the account team change the retention setting or set up a separate sandbox organization, or run Claude Code through a 1P API organization with standard retention.
- Under the BAA: on a HIPAA-ready Enterprise plan, swap ZDR for the HIPAA configuration applied to both Claude Code (local mode) and Cowork (local mode).

Do not submit protected health information (PHI) through any of the fixes marked as outside the BAA.

**Symptom: a newly released Covered Model isn't listed**

On subscription and seat-based Enterprise plans, access arrives in stages. An organization may have to wait, and changing its configuration is unnecessary. A second possibility is that the model belongs to a limited access program, open only to approved partners.